**Four review steps, four plugin components, one report**

To review a file from four angles and produce one combined report, a Claude Code plugin command can assign each angle to a different component. A plugin script handles static analysis, an agent does the deep review, a skill checks best practices, and a template shapes the documentation. The script and template lines look like this, with `$1` as the file argument and `${CLAUDE_PLUGIN_ROOT}` as the plugin's absolute path:

```markdown
File to review: @$1
!`node ${CLAUDE_PLUGIN_ROOT}/scripts/lint.js $1`
Template: @${CLAUDE_PLUGIN_ROOT}/templates/review-report.md
```

This design is the multi-component code review example in the command-development reference of the plugin-dev plugin, in anthropics/claude-plugins-official.